**Gotchas file: an unapproved response cannot be undone**

The gotchas file of the review-reputation skill, part of Anthropic's Small Business plugin, explains why posting a review response without approval is irreversible. It describes a review response as permanent, public and attributed to the business owner by name, and says that every future customer who finds the review will read it. In the file's words, "There is no version of 'we'll fix it next run' that undoes it."